Two pieces of text go into a request that gives Claude a role: the role description and the user's question. The Anthropic Python SDK keeps them apart. Here the question about sorting dictionaries is an entry in `messages`, the model is Claude Opus 5.6, and the answer is read from `message.content`.

```python
import anthropic

message = anthropic.Anthropic().messages.create(
    model="claude-opus-5-6",
    max_tokens=1024,
    system="You are a helpful coding assistant specializing in Python.",
    messages=[{"role": "user", "content": "How do I sort a list of dictionaries by key?"}],
)
print(message.content)
```

The role sentence stays outside that list. It has its own argument on `messages.create`, named `system`.